**Q: I've been reading about the Canopy app from the re:Invent 2025 coding agent demo. How are epics supposed to show what's finished underneath them?**

Scenario 4 in prompts/canopy/BUILD_PLAN.md, in the archived anthropics/riv2025-long-horizon-coding-agent-demo repository, covers this. An epic is an issue that other issues attach to as children, and the link is made through the Epic field. The test creates the epic "User Authentication" and links the story "Login page UI" and the bug "Password reset broken" to it. The epic's detail panel must list its child issues with progress, which updates when a child is marked Done ("33% if 1 of 3"). In the Roadmap view the epic has to appear as a timeline bar, and once a due date is set, that bar must reflect the dates.